**One help article, three topics, one URL**

*Our help-center articles each cover several topics. Can a single result I send to the Claude Messages API carry more than one passage under the same link?*

Yes. A `search_result` block, the content type that lets Claude cite your own documents, has a `content` field that is an array of text blocks. Keep one `source` and one `title` for the article, and give each topic its own entry:

```json
{
  "type": "search_result",
  "source": "https://help.example.com/account",
  "title": "Account Guide",
  "content": [
    {"type": "text", "text": "Billing: ..."},
    {"type": "text", "text": "Passwords: ..."},
    {"type": "text", "text": "Closing an account: ..."}
  ],
  "citations": {"enabled": true}
}
```

An API guide could be divided the same way, with one block each for authentication, rate limits and error handling. Citations are disabled by default, so set `enabled` to `true` to get them.